# Paths and IDs in a memory store on Amazon Bedrock

In the Managed Agents beta API on Amazon Bedrock, a memory store holds memories, each a text document at a path. Every memory therefore has two labels, and they do different jobs. The ID is the handle: retrieving, updating or deleting a memory means passing its ID, and that value survives any change of path. The path is the memory's location in the store, and it can change.

The Update a Memory endpoint changes the path through its optional `path` body parameter (string or null). Supplying a new path renames the memory while preserving its `id`. Leaving the parameter out leaves the memory where it is.

## Structure of a valid path

A path begins with `/` and is divided into segments, at least 1 and at most 20. No segment may be empty, and none may be `.` or `..`.

| Path | Verdict |
|---|---|
| `/team/style.md` | Valid, with two segments |
| `team/style.md` | Invalid, because the leading `/` is missing |
| `/team//style.md` | Invalid, because one segment is empty |
| `/team/../style.md` | Invalid, because `..` is not allowed |

Letter case matters, so `/Team/style.md` and `/team/style.md` are different paths.

## Length and characters

The minimum length is 2, which `/a` meets, and the maximum is 1,024 bytes. The text must be in Unicode Normalization Form C (NFC). Control characters and format characters are forbidden, as are the line separator U+2028 and the paragraph separator U+2029.